SDK middleware, which lets developer code intercept and modify the Anthropic SDK's requests and responses, has stable status on these platforms:

- Claude API
- Amazon Bedrock
- Amazon Bedrock (bedrock-runtime)
- Claude Platform on AWS
- Claude Models on Google Cloud (Anthropic managed)
- Claude Models on Google Cloud (Google managed)
- Microsoft Foundry

Both Amazon Bedrock entries and both Google Cloud entries carry the same status.